The mcp-builder skill in Anthropic's `anthropics/skills` repository sets five documentation requirements for an MCP server in its best practices reference. The author should provide clear documentation of all tools and capabilities, include working examples (at least 3 per major feature), document security considerations, specify required permissions and access levels, and document rate limits and performance characteristics.